Auto-continue at the token limit was added to Claude Desktop in v20.10192.0 (2026-12-29) for third-party (3P) deployments. A Code session that the limit had stopped went on by itself when the limit reset, provided the reset came within 24 hours. Administrators who wanted it off unless a user turned it on set `autoContinueAtUsageLimit` to `false` in Claude Code's managed settings.